Marcus runs internal training at an insurance broker and surveys colleagues by email to learn who works with Claude. A developer on his team offers to replace the survey with a small Go program.

The program needs user activity from organization analytics, which the Anthropic Go SDK provides through the beta method `client.Beta.Organization.Analytics.Users.List`. That method sends GET /v1/organizations/analytics/users.

```go
// client is the SDK client, ctx is a context.Context
// query is an anthropic.BetaOrganizationAnalyticsUserListParams
activity, err := client.Beta.Organization.Analytics.Users.List(ctx, query)
```

The call returns `*pagination.PageCursor[anthropic.BetaAnalyticsUserActivity]` and an error. A similarly named method, `client.Beta.Organization.Users.List`, is a different call: it requests GET /v1/organizations/users and returns `*pagination.Page[anthropic.BetaOrganizationUser]`. For activity records, the developer picks the method that has `Analytics` in its path.